Advisor-side caching in the Claude API's beta advisor tool relies on a stable prefix. The prompt the advisor model receives on its Nth call is the prompt from call N-1 with one more segment appended. When `caching` is set on the tool definition, every advisor call writes a cache entry, and the following call reads up to that point and pays only for the delta. The effect is visible in `usage.iterations`, where `cache_read_input_tokens` turns non-zero on the second and later `advisor_message` iterations.